**Does MCP wait until one spec release ships before anyone plans the next one? I assumed it was strictly one after the other.**

No, the cycles overlap. SEP-3398 (Release Cycle Updates), a Model Context Protocol (MCP) process proposal created on 2026-09-17 and accepted on 2026-10-14, starts planning for the following specification release 2 months before the current release, while the current release is still in stabilization. Measured from the other end, that start date is 8 months before the following release. The two months of planning end on the day the current release is published, and the Core Maintainer review window for the following cycle, the period in which Core Maintainers formally review proposals, opens on that same day.